**I've been on threshold compaction (`compact_20260112`) for a while. Can I make one manual summary mid-conversation and let the threshold version take over again afterward?**

That mix doesn't work, because of two separate restrictions in the Claude API.

First, the manual request itself: the on-demand `compaction` parameter (beta, header `compact-2026-09-04`) and `context_management`, the field for threshold compaction and context editing, can't be sent on the same request. You would have to leave `context_management` off the request that asks for the summary.

Second, the turns that follow: on-demand compaction returns a signed `compaction` block that replaces the summarized messages in your history, and `compact_20260112` can't run on any request carrying that signed block. While the block is in `messages`, threshold compaction can't take over, so plan on requesting later summaries yourself.